Plugins written by outside authors run inside a bookkeeping product, one deployment per accounting firm. The developer reasons that a buggy plugin can run up charges only for its own firm, because the deployment holds that firm's token. An API key is also present in the environment.

The limit that the developer relies on comes from Linked billing, in the Claude Platform OAuth beta: each linked customer's OAuth access token can bill only that customer. It holds for requests authenticated by the token. When an API key goes out on the request, the Claude API authenticates with the key, and the request is no longer limited to that customer.

Unsetting `ANTHROPIC_API_KEY` in each deployment removes that path. In the Anthropic SDK, passing the firm's token when building the client also makes that client send only the token.